# How to send two thinking betas on each Claude platform

Claude has two beta features under the `thinking` parameter that need a beta value delivered in the platform's own way.

**Step 1: Pick the values.** Thinking block-binding controls consist of `thinking.block_binding` plus `input_transformations` and need `thinking-binding-controls-2026-08-01`. The setting `thinking.display: "updates"` needs `thinking-display-updates-2026-08-18`; a request lacking it has `"updates"` rejected as an unknown `display` value.

**Step 2: Confirm platform and model.** The `"updates"` beta runs on the Claude API, Claude Platform on AWS, Amazon Bedrock, Google Cloud Vertex AI and Microsoft Foundry, for Claude Fable 5.2, Mythos 5.2, Fable 5.1, Mythos 5.1, Fable 5, Opus 5.6, Opus 5.5, Sonnet 5.6 and Sonnet 5.5 (with adaptive thinking). Block-binding controls share one beta name across the first four platforms, and Foundry support is unconfirmed.

**Step 3: Place the block-binding value.** Vertex AI and Claude in Amazon Bedrock take a header:

```
anthropic-beta: thinking-binding-controls-2026-08-01
```

Bedrock's InvokeModel API takes a body field:

```json
{
  "anthropic_beta": ["thinking-binding-controls-2026-08-01"]
}
```

**Step 4: Prepare for rejection.** Anywhere the block-binding header is refused, fall back to the strip-and-retry approach. Foundry deployments should plan for this, given the unverified status.

**Step 5: Separate the controls from the enforcement.** The beta supplies controls, while history-editing enforcement follows its own rule. On Claude Opus 5.6, Claude Sonnet 5.6, Claude Fable 5.2 and Claude Mythos 5.2 it applies to every account, so an application that edits conversation history on those models has to handle it even where the header cannot be used.